**We run Claude Code with ZDR, and linking the Claude GitHub App keeps failing. I'm fairly sure a GitHub permission is missing somewhere. Which one should I look for?**

There is no missing permission to find, because GitHub permissions aren't what stops the link. The cause is zero data retention (ZDR) for Claude Code. To link the Claude GitHub App to a Claude organization, Anthropic has to store that organization's GitHub connection, and ZDR doesn't permit it to be stored. An organization with ZDR enabled for Claude Code therefore can't complete the link, whatever its GitHub roles and app permissions look like. For a way forward, talk to your Anthropic account team about your ZDR configuration.